**Can the API still show me the text of a chat its owner deleted?**

*I believed deleting in claude.ai only hid the chat from the user, with the Compliance API keeping a full copy for Claude Enterprise admins.*

That belief is mistaken. When a user deletes a chat in claude.ai, its message content, attached files, tool-generated files and artifacts are deleted along with it. The exception is certain documented content that remains after a delete.

The record itself stays visible. List chats keeps returning the chat, now with `deleted_at` populated and an empty `name`. Get chat messages returns its messages too, but without their content. You can see that the chat existed and was deleted, and an export should mark it that way.